Thinking on the Claude API pays off most in two cases: complex multistep reasoning, and reflection after tool use. A prompt can shape it before Claude responds and also between tool calls, where it is called interleaved thinking. This example directs Claude's reasoning at tool results:

```text
After receiving tool results, carefully reflect on their quality and determine optimal
next steps before proceeding. Use your thinking to plan and iterate based on this new
information, and then take the best next action.
```